How long a reply from Anthropic's support team takes depends on two things, the Claude plan involved and how severe the issue is. A specialist needs to look into the request after it arrives, and the answer then shows up in the conversation that the user already opened. This way of working, in which the user writes in and a response follows later instead of in a live exchange, is what makes Claude support asynchronous.